# Briefing: What the Editing Step Asks of a Skill Author

**Subject.** Step 4, "Edit the Skill," of the skill-creator skill in the financial-analysis plugin of Anthropic's financial-services repository. A skill is a self-contained package, built around a SKILL.md instruction file, that extends Claude's capabilities. Step 4 applies to newly generated and existing skills alike.

**Design guides.** Two files hold established best practices, and the choice between them depends on the skill's needs. For multi-step processes, `references/workflows.md` covers sequential workflows and conditional logic. For specific output formats or quality standards, `references/output-patterns.md` covers template and example patterns.

**Where work starts.** Implementation opens with the reusable files in `scripts/`, `references/` and `assets/`. The user may have to contribute. With a `brand-guidelines` skill, for instance, brand assets or templates for `assets/` may need to come from the user, as may documentation for `references/`.

**Testing.** Any script added to the skill must actually be run, to make sure it is free of bugs and produces the expected output. The exception concerns large sets of similar scripts, where only a representative sample needs testing, so that confidence is weighed against time to completion.

**Cleanup.** The initialization script, `init_skill.py`, places example files in all three resource directories to demonstrate structure. Most skills won't need every one, and those not needed should be deleted along with unneeded directories.

**SKILL.md rules.** The writing guideline is to always use imperative/infinitive form. The YAML frontmatter, the metadata block at the top of the file, carries `name` and `description`, and no other field is to be included.